**Q: Can one feed give me the full CMEK picture? I'd like to build a dashboard on Anthropic's Compliance API Activity Feed alone.**

That feed covers only part of it. Changes to your customer-managed encryption keys (CMEK) configuration appear in the Compliance API Activity Feed, but key operations don't. Key operations are the things Anthropic does with your key, such as asking it to wrap or unwrap a data key.

For those, add a second input to the dashboard: your cloud's audit log, which can record every operation Anthropic performs with the key. If your cloud requires that logging to be turned on, the CMEK setup page for your key management service lists it as a prerequisite.